### Workspace filtering, skills analytics and autoloading in the 2026-12-07 PHP release

Narrowing a workspace listing by user profile became possible in the Anthropic PHP SDK on 2026-12-07, through a filter called `user_profile_ids`. Skills analytics for an organization began including a plugin identifier, `plugin_id`. A storage capacity error on workspaces was given the code `storage_capacity_reached`, and failures from the eligibility list methods got typed errors. On the performance side, built-in type names no longer caused the client to run autoloaders. These changes all shipped in version 1.18.0.